**Code review: a bug fix that grew, with Claude Fable 5**

A developer ran a coding agent on Claude Fable 5 at `xhigh` effort and asked it to fix one off-by-one error. Effort is the setting that balances intelligence, latency, and cost. The resulting change fixed the bug, and it also extracted a helper, tidied nearby code, and arrived with an elaborate pull request description.

**Comment 1: effort.** `xhigh` is meant for the most capability-sensitive workloads. Most tasks should start at `high`, and a routine fix can run at `medium` or `low`. Higher effort often brings strong verification and the most rigorous results from Claude Fable 5, but on routine work it can also lead to more context gathering and deliberation than needed.

**Comment 2: scope.** If you keep higher effort, prompt against unrequested tidying and refactoring:

```text
Don't add features, refactor, or introduce abstractions beyond what the task requires. A bug fix doesn't need surrounding cleanup and a one-shot operation usually doesn't need a helper. Don't design for hypothetical future requirements: do the simplest thing that works well.
```

The prompt can go further. It can forbid error handling for scenarios that cannot happen, confine validation to system boundaries (user input and external APIs), and rule out feature flags or backwards-compatibility shims where the code can just be changed.

**Comment 3: the description.** Heavily structured PR descriptions are one known form of over-elaboration in un-steered Claude Fable 5, especially at higher effort. Others are long root-cause explanations, tours of options it won't take, and comments narrating the next line. There is no need to ban each by name: Claude Fable 5 follows instructions well enough that one short brevity instruction works as well as the full list.